# Decision Guide: From Symptom to Cause in a Zoom Contact Center iOS Integration

The partner-built Zoom plugin for Claude, in Anthropic's anthropics/knowledge-work-plugins repository, has a preflight runbook for Zoom Contact Center on iOS. Two of its parts help narrow down a failure: a set of quick probes and a fast decision tree.

## Run the three probes

- Call the engagement context/status APIs and see whether the values they return are valid.
- Take the target channel through its start/end flow once, end-to-end.
- Watch whether listener callbacks fire on switch events and end events, with no stale state left over.

## Find the symptom

| What you see | Where the runbook points |
|---|---|
| The UI does not open | An invalid `entryId` or `apiKey`, or a missing init/listener sequence |
| Events are missing | A listener registered too late, or one that detached unexpectedly |
| Rejoin or resume fails | Lifecycle callbacks, or a deep-link/scheme configuration mismatch |

## Choose what to inspect

When nothing appears on screen, look at the two credentials, `entryId` and `apiKey`, and at the startup code that initializes the SDK and attaches listeners. Either one can explain a UI that never opens.

When the UI works but expected events never arrive, concentrate on the listener. Ask when it was registered, and whether it was still attached at the moment the event should have been delivered.

When an engagement cannot be rejoined or resumed, check two things. The first is the handling of lifecycle callbacks. The second is whether the deep-link or scheme configuration matches.